**Beta header set, Admin API key in use, still 404 from organization webhooks. What's left?**

Three causes remain for a `404` from organization webhooks (beta on the Claude API, header `anthropic-beta: webhooks-2026-10-07`):

1. Your organization has HIPAA readiness enabled. Such an organization can't use organization webhooks.
2. Anthropic hasn't turned on organization webhooks for your organization. Without HIPAA readiness, an organization that can use customer-managed encryption keys has them. Any other organization, including one with only customer-owned storage, requests access through its Anthropic account team.
3. The `webhook_endpoint_id` in the path doesn't match an endpoint in your organization.

Calling `GET /v1/organizations/webhooks`, which takes no ID, separates these cases. If the list works and a request for one endpoint fails, check the ID.